A QA engineer at an outdoor-gear retailer has two hundred test cases for the store's shopping assistant. Each opens a fresh chat, asks one question and passes, yet shoppers report trouble deep into long sessions.

Anthropic's "A guide to the anatomy of effective commerce agents" (September 2, 2026, by Ali Shazal and Matthew Koen) describes this pattern. The authors said they had observed most eval suites to be heavy on clean-state cases, meaning tests that begin with no prior history. If a behavior emerges only after a busy first turn or an earlier contradiction, a clean-state case passes on every configuration and yields no meaningful data.

Their advice is to make sure a share of cases starts from long, messy, or contradictory histories. Because the model's API is stateless, she can construct such a history directly, append the test message and let the agent run from there.